A brewery's inventory agents sign in without trouble, but Tomasz inherited the Keycloak setup and isn't sure that one field on the **Advanced** tab does anything.

The field is **Custom audience mapping**, on the client that represents the self-hosted Claude Managed Agents deployment. It maps from the deployment's identity provider to the realm's issuer URL, such as `https://keycloak.example.com/realms/tickets`. Keycloak is the authorization server for the workload authorization grants that the deployment signs.

To test the field, Tomasz changes its value and has the test agent call a tool, using a new session and a vault credential with every scope. The session's deployment log must show an `answer` of `invalid_grant`. He then puts the original value back and makes the same call in another new session, where it must work. This change can stop any agent, not only the test agent.